**`Anthropic()` with no arguments: how does that reach our server?**

*A Python sample for self-hosted Claude Managed Agents builds the client with empty parentheses. No URL, no key. What am I missing?*

The configuration comes from environment variables. The Anthropic SDK reads the server's address from `ANTHROPIC_BASE_URL` and the server API key from `ANTHROPIC_API_KEY`. With both exported, this client calls your self-hosted server:

```python
from anthropic import Anthropic

client = Anthropic()
```

The `ant` CLI reads the same pair, so every `ant` command in that terminal reaches your server too.

Set the variables in a terminal that you keep for this server only. Don't run Claude Code or `docker compose` there, because both of them also read `ANTHROPIC_BASE_URL` and `ANTHROPIC_API_KEY`.